**Why the tool runner may skip calls before a `fallback` block**

A reply can contain tool calls followed by a `fallback` block. The Anthropic Python SDK tool runner (`client.beta.messages.tool_runner()`) leaves those earlier calls unexecuted when the `resumption-2026-10-08` beta is in use. A related behavior concerns turns that end with the stop reason `pause_turn`: the runner forwards the token belonging to the pause or, lacking one, switches the feature off. That token handling applies when the beta `resumption` feature is enabled.